Sending an email or creating a draft in Zoom Mail from a server takes two preparation steps: compose the message in RFC 2822 format, then base64 encode it. The encoded string goes into the `raw` field of the JSON request body, for example in a POST to `/emails/mailboxes/{email}/messages/send`:

```javascript
body: JSON.stringify({
  raw: encodedMessage
})
```

Here `encodedMessage` holds the base64 text of the message. The Zoom plugin's `zmail-sdk.md` reference, in anthropics/knowledge-work-plugins, lists this email format rule among the limitations of the Zoom Mail REST API.